**Q: How does the Cookbook's orchestrator hand its plan to my Python code, and what if a subtask comes back incomplete?**

It hands over XML. The Claude Cookbook orchestrator-workers recipe (December 19, 2024) chose XML for structured output because it is a reliable, language-model-friendly format. The recipe's `parse_tasks()` function reads the planning LLM's XML line by line and turns each `<task>` block, with its `<type>` and `<description>`, into a dictionary. Incomplete blocks are handled at the closing tag:

```python
elif line.startswith("</task>"):
    if "description" in current_task:
        if "type" not in current_task:
            current_task["type"] = "default"
        tasks.append(current_task)
```

A task with no description is dropped and never reaches a worker. A task that has a description but no type is kept, with its type set to `"default"`.